A sales engineer named Lucia used to tag her team's Slack assistant and then stare at an empty thread, unsure whether her request had registered or whether she should send it again.

Anthropic's August 13, 2026 update to Claude Tag, its product that adds Claude to a Slack channel, changed that wait. Claude now acknowledges a request in seconds instead of operating silently while it starts up. Anthropic credits the additional context Claude holds for the quicker response.

The improvement has a stated limit. Anthropic noted that the work itself takes as long as it always did. What is gone is "the silent first minute when you couldn't tell whether it heard you." Lucia gets early confirmation that Claude received her message, and she should allow the same time as before for the finished result.